**Three access paths from a Managed Agents agent to its memory**

An agent in Claude Managed Agents can reach a memory store, a set of text documents that persists across sessions, in one of three ways. The path depends on where the session runs.

**The mounted directory.** In the standard arrangement, an attached store is mounted as a directory in the session's sandbox. The agent uses its regular file tools on it, so the agent toolset must be enabled when the agent is created.

**The synchronized copy.** A self-hosted sandbox has no live mount. The environment worker fetches every attached store into the sandbox before the agent's tools run and keeps the local files in sync with the store. This path is closed on Claude Platform on AWS and on Claude Models on Google Cloud (Anthropic managed), where sessions on self-hosted environments cannot use memory stores.

**Service-run tools.** Amazon Bedrock mounts no directory, and the agent calls memory tools that the service runs. Memory store requests there carry the `managed-agents-2026-04-01` beta header, `agent-memory-2026-07-22` must not be sent, and AWS's documentation covers setup.

The feature is in beta on all four platforms that offer it: the Claude API, Amazon Bedrock, Claude Platform on AWS and Claude Models on Google Cloud (Anthropic managed). It supports twenty models:

- Haiku and Sonnet: `claude-haiku-4-5-20251001`, `claude-haiku-5-5`, `claude-sonnet-4-6`, `claude-sonnet-5`, `claude-sonnet-5-5`, `claude-sonnet-5-6`
- Opus: `claude-opus-4-5-20251101`, `claude-opus-4-6`, `claude-opus-4-7`, `claude-opus-4-8`, `claude-opus-5`, `claude-opus-5-5`, `claude-opus-5-6`
- Mythos and Fable: `claude-mythos-preview`, `claude-mythos-5`, `claude-mythos-5-1`, `claude-mythos-5-2`, `claude-fable-5`, `claude-fable-5-1`, `claude-fable-5-2`